**Q: Open Targets in Claude Code. Commands?**

In Claude Code, the Open Targets integration is installed as a plugin from the `anthropics/life-sciences` marketplace. It gives Claude access to the Open Targets Platform's drug target and disease association data. Add the marketplace first:

```
/plugin marketplace add anthropics/life-sciences
```

Then install the plugin:

```
/plugin install open-targets@life-sciences
```

Restart Claude Code after the install. When it is running again, check that the Open Targets server is connected by entering:

```
/mcp
```

The order matters: add the marketplace, install the plugin, restart, and then verify the connection.